# Troubleshooting: missing files and skills on a self-hosted worker

These entries apply to Claude Managed Agents (beta) sessions in a `self_hosted` environment, where a worker on your own host, either the `ant` CLI or an SDK worker, runs the agent's tools.

## "My collection script finds nothing in `/mnt/session/outputs`"

That directory belongs to Anthropic's cloud sandboxes, where the session's system prompt asks the agent to copy final deliverables into it. A self-hosted sandbox has no such directory, and its system prompt omits the instruction. The worker uploads no deliverables, so look where the agent wrote them, which is usually somewhere under the working directory.

To gather them in one place, name a directory by its full path in the agent's system prompt. The worker's file tools must be able to write there, which leaves two choices:

- A directory inside the working directory, such as `/workspace/outputs` when the working directory is `/workspace`.
- A directory anywhere else, which is possible only with an SDK worker. Add it to `allowed_roots` (TypeScript: `allowedRoots`; Go: `AllowedRoots`).

## "The agent can't find its skills"

Check which working directory the worker uses. Skills land in `<workdir>/skills/<name>/`. With a working directory of `/srv/agent`, for instance, a skill named `reports` sits in `/srv/agent/skills/reports/`. For any working directory other than `/workspace`, edit the agent's system prompt so Claude can find the skill files.

## "An executable inside a skill won't run"

Find out who extracted the skill. The CLI and SDK workers preserve whatever executable permissions the skill bundle records, so the agent can run those files directly. If your own code downloaded the skill, setting executable permissions is your job, and the fix is to add that step after the download.